Walter, a retired bus driver, asked Claude for a shopping list on his phone's home screen and now squints to read it. He raised his phone's font size, yet the words barely grew. His list is a custom widget from Claude for Android, a beta feature on the Pro, Max, and Ultra plans, and widget text follows the device's font size only where it has room.

He has two remedies. The first is to use a larger size: he touches and holds the widget, then drags its edges. The second is to ask Claude for larger text. He can make that request in the chat where the widget was made, with something like "Make the text on my shopping list bigger."